**Q: I'm about to set up Anthropic's Small Business plugin and I like being prepared. What sort of things will the onboarding ask me about my business?**

The example transcript for smb-onboard, the plugin's onboarding skill, shows five interview questions:

1. A one-liner for what the business does.
2. How many people work there, including the owner.
3. The top three headaches right now.
4. Which tools are already used day-to-day.
5. How often Claude should check in: daily, weekly or only when asked.

The skill's happy-path pass criteria require these interview questions to be asked one at a time. Short answers appear in the example: the made-up owner says "Hardware store. Retail and light contractor supply." for the first and chooses weekly check-ins on Monday mornings for the last.